**Q: I want to quit Claude Code, but it says `Background work is running`. Do I have to wait, and will my subagents fail if I leave?**

You have another option from Claude Code v2.1.198, when that exit dialog began offering `Move to background and exit`.

The same release extended the exit handoff to background subagents. Instead of being reported as failed, they resumed from their transcript on the next wake. Background sessions keep running without a terminal attached, and you can see them in agent view by running `claude agents`. Agent view is in research preview, so its interface may change.